Anthropic says that when it uncovers gaps in Claude's capabilities on domain-specific tasks requiring deep subject matter expertise, it can partner with experts in the field to teach Claude to improve on those tasks. The knowledge is encoded in the Claude models that are released publicly. All users of Claude models then benefit, whether they work in Claude Code, in claude.ai, or in their own Claude-powered systems and applications. The statement comes from a December 12, 2025 article about Diode Computers.